**`mcp-publisher login dns`: when to run it**

`mcp-publisher login dns` signs in to the official MCP Registry (in preview) by checking a TXT record on your domain, so the login comes after the record is live. Generate the record from your key pair, then add it in your DNS provider's control panel. It belongs on the apex, such as `example.com`, and not under a selector such as `_mcp-auth.example.com` or `_mcp-registry.example.com`. The Registry does not see a record under a selector, and authentication then fails with a generic signature error. Propagation may take several minutes; log in after it finishes.